**Base64 ZIP in a JSON body, or two ZIPs at once?**

*My integration tool prefers JSON. Could I encode the marketplace ZIP for `validate_archive`? And can I batch two marketplaces per call?*

Both ideas return `400`. The Claude Enterprise Plugins API endpoint needs `multipart/form-data` with exactly one `archive` part, sent as a file part with a file name. A missing or repeated `archive`, a part that isn't a named file, or any additional form field fails the request. In the Python SDK:

```python
import anthropic

client = anthropic.Anthropic()

with open("marketplace.zip", "rb") as archive:
    report = client.organization.plugin_marketplaces.validate_archive(archive=archive)
```

Size failures use a different status. When the `archive` part or the request's declared body length exceeds 32 MB, you get `413`; trim the archive or validate the repository by URL.